**Short-lived server-side history without a new endpoint**

Code that already calls `POST /v1/messages` and reads the message it returns can have the Claude API remember a conversation briefly while keeping that same endpoint and that same response shape. One extra field in the request body does it, and each follow-up then carries only what has been added since the last reply:

```json
"thread": {"type": "continue", "previous_message_id": "<previous response id>"}
```

This beta feature is called a message thread. Its field is `thread`, and its beta header is `message-threads-2026-08-12`.